Keeping track of matters, deadlines, holds, demands and outside counsel across a whole litigation portfolio is the management job that one Claude marketplace plugin describes as its own. That plugin is called Litigation Legal, and its listing sits at the address claude.com/marketplace/plugins/litigation-legal in the Claude marketplace.